Whether a Claude Enterprise user can hit a usage limit depends on the kind of plan. With Standard and Premium seats on a seat-based plan, usage limits are in effect. Where neither the plan nor the seat caps usage, no tokens are bundled in, and the organization pays for what it actually consumes, the plan is a usage-based Enterprise plan, which is the category that the single Enterprise seat falls into.